An organization owner at a car-dealership group connected the company's Slack workspace in claude.ai on Monday. The next day, a developer expects every showroom channel to have a record for Claude, yet a lookup for the newest showroom finds nothing.

The Claude Tag API (beta, Claude Enterprise organizations only) treats ownership and setup as two different states.

**Owned:** While the connection that the organization owner made in claude.ai is active, the organization owns the workspace and its channels.

**Set up:** Claude Tag holds a settings record for that channel or workspace. Only then does it have an ID in the API and appear in the API's lists.

The showroom channel is owned but has no record. It gets one when a person sets it up in claude.ai, when Claude is first used in it, or when the developer calls Set Up Slack Channel with Slack's workspace and channel IDs.